Confirm that the key is usable before reporting a captured content 503 tied to a customer-managed encryption key, because that Compliance API error warrants escalation only when it continues with a working key. The other 503s from the endpoints for local sessions (run on users' machines), covering the index, retention overrides and session tags, along with captured content errors unrelated to a key, merit a report once they recur across runs. Send it to your Anthropic representative with the `request-id` response header; service-wide incidents are a matter for status.anthropic.com.